**A slow trickle outlasts its cursor**

A low-priority background job at a telecom equipment maker reads one page of a long local session transcript every hour. On the second day, the Claude Compliance API returns a 400 `invalid_request_error`, although the token came from the latest response:

```text
The page cursor has expired. Restart the walk without a page parameter; results will reflect the current retention boundary.
```

Cursors on `GET /v1/compliance/apps/sessions/local/{session_id}/messages` expire 24 hours after the walk began, a walk being one pass through the pages. The clock counts from the start of the walk.

The job must restart without a `page` parameter and should finish each walk within 24 hours. The new walk reflects the retention boundary in effect when it starts, so messages that aged out of the retention period in the meantime are no longer returned.